"Failed" is the only word that Ingrid gets about last night's review of the trip-booking agents at her fishing-charter business. They run on a self-hosted Managed Agents server with risk detection, which reviews sessions and flags high-risk ones.

The first response to "Failed" or "Last check didn't finish" is another attempt: click **Run check**, or wait for the next check. One cause is a server shutdown while the check was running.

Should the second attempt fail too, Ingrid searches the server log for `call failed`. On those lines, `status` is the answer that her inference provider gave. She then confirms two things: the server's inference credential can call `claude-haiku-5-5`, and the provider's requirements are met.